**How to set up a biotech due-diligence request in Claude**

1. **Collect the documents.** You need PDFs of three SEC filings (the 10-K annual report, the 10-Q quarterly report and the proxy), the clinical trial protocol and the patent filings. Put most of your preparation time here. What Claude returns depends mainly on what it has to read, so a complete set matters more than a finely worded request.

2. **Deliver them together.** Attach all five documents in one message before you send the prompt. If the files are already saved on your computer, the Claude Desktop app can read them straight from a folder, which saves uploading them one at a time.

3. **Raise the effort level.** This setting in the model menu controls how deeply Claude reasons, and financial analysis across several documents is worth a higher level.

4. **Write a prompt with three parts.** State the decision that the analysis feeds, name the documents and list the deliverables. For an example company:

> I'm evaluating Meridian Therapeutics (~$4B mid-cap biotech) ahead of their Phase III readout. I've uploaded the 10-K, 10-Q, proxy, trial protocol, and patent filings. Evaluate the science and trial design. Build a risk-adjusted pipeline valuation. Produce a research memo and a downloadable model.

5. **Add a boundary.** One more sentence tells Claude to stay inside the filings and to report gaps where it might otherwise fill them:

> Work only from the documents I've uploaded; where the filings don't support a number, say so instead of estimating.

The structure of decision, documents and deliverables works for whichever company you evaluate next.